**Five-hour spend limit** and **Seven-day spend limit** are two fields on a self-managed seat tier (a tier the organization creates itself) in Claude for government. The first sets how many dollars each user on the tier can spend in a 5-hour window, and the second does the same for a 7-day window. Both apply at the same time. The limit a user reaches first stops them, and further requests are refused until that limit resets.